An engineering director wants analysts to keep searching the web with Claude, while coding sessions work without web search. The administrator of the company's third-party (3P) Claude Desktop deployment had assumed that the choice was all or nothing.

The setting that turns off built-in tools, `disabledBuiltinTools`, became more precise in Claude Desktop v19.9903.0 (2026-12-10). With that release, an entry for `WebSearch` or `WebFetch` could cover only Code, or everything except Code. The administrator uses a `WebSearch` entry that covers only Code, which leaves search available elsewhere in the app.

The change came with a warning: at least one plain entry must stay in the list. Without one, older versions of Claude Desktop turn off every built-in tool. Before saving, the administrator confirms that `disabledBuiltinTools` still holds a plain entry beside the Code-only one.